**Q: `Add-AppxProvisionedPackage` fails with `0x80070005` on the offline Claude Desktop `.msix`, right after I removed the standard package. Reboot and retry?**

No reboot. Error `0x80070005` ("Access is denied") while provisioning the offline package of Claude Desktop on third-party (3P) on Windows calls for a different fix. Have every signed-in user select **☰ > File > Exit** in Claude Desktop, then rerun the command immediately. The same remedy applies if you use Anthropic's Intune script `Install-Claude.ps1` and it prints "ERROR: Access is denied." and exits with code 1.

If it fails again, or if provisioning fails with any other error, leave the device as it is. Don't restart it, don't have users sign out, and contact your Anthropic representative.